Mapping Messages API traffic to rate limits on Claude Platform never requires choosing between several candidate groups. Any model string that you send, whether a dated ID or an undated alias, has one match only. A lookup table keyed by model string is therefore unambiguous: build it by listing entries from the Rate Limits API (an Admin API feature) and recording, for every `model_group` entry, each string in its `models` list.